**TODO(workshop-5): the memory mount**

TODO(workshop-5) is a stub in `src/lib/analysis.ts`, completed in Act 3 ("One company, done properly") of the research-desk workshop in Anthropic's cwc-workshops repository. It attaches the desk memory at the point where an analyst session is created. The attachment is a `memory_store` resource with `read_write` access and mount instructions. The workshop draws a lesson about Claude Managed Agents from it: "Memory isn't a separate API the agent calls; it's a filesystem the session is born with."